Six competitors crowd the market for Fatima's catering-software startup, and she wants to see whether any space is still open. The competitive-brief skill in Anthropic's marketing plugin, from the knowledge-work-plugins repository, includes a Positioning Map for this. It plots competitors on a 2x2 matrix, a grid of four quadrants formed by two axes.

The axes are meant to be the two most important dimensions for the market in question, so they vary from one analysis to the next. The skill offers common pairs, among them Price vs. Capability and Point Solution vs. Platform. Once the competitors are placed, the goal is to identify which quadrant is underserved, or where the user's differentiation is strongest.

Fatima can run `/competitive-brief` with the six names and add what she sells and her key differentiators, context the skill treats as optional but recommended.